**Q: Before I run this against Anthropic's Compliance API: deleting a Code Artifact takes every version with it and there's no undo, right?**

Right on both counts. The Delete Code Artifact endpoint permanently deletes a Code Artifact and all its versions, and it is a destructive operation that cannot be undone. The request identifies the Artifact by `artifact_id` and has no `version_id` in its path:

```
DELETE /v1/compliance/apps/code/artifacts/{artifact_id}
```

Check the ID before sending the request. If you want a copy of anything, download it first with Download Code Artifact Content for the current content or Download Code Artifact Version Content for an individual version.